# Decision guide: getting a hosted service into the Claude Code CLI

A hosted MCP (Model Context Protocol) server gives Claude Code tools from a service reached over a URL. How you connect one depends on how the service authenticates and on whether you have already set it up on claude.ai.

**Is it already a connector on your claude.ai account?** Connectors added at claude.ai/customize/connectors load automatically in the Claude Code CLI. The condition is that you sign in to the CLI with that same account.

**Does the service use OAuth?** Sentry, Linear and Notion are examples that do. Find the server's URL in the Anthropic Directory or the vendor's documentation, and add it as you would any hosted server:

```bash
claude mcp add --transport http sentry https://mcp.sentry.dev/mcp
```

The sign-in happens afterward, in the browser. Until you finish it, `claude mcp list` reports `! Needs authentication` for the server, which is normal at this stage.

**Does the service use a static token?** In that case you supply the credential when you add the server, by including this flag in the `claude mcp add` command:

```text
--header "Authorization: Bearer <token>"
```

| Situation | What you do | When authentication happens |
| :- | :- | :- |
| Connector on claude.ai | Sign in to the CLI with that account | The connector loads automatically |
| OAuth server | Add the URL | After adding, in the browser |
| Static-token server | Add the URL with `--header` | The token is given at add time |